The **Enterprise Frontier Safeguards** card reads **Ineligible** in the Claude Console of a sports-statistics company, and saving a workspace with its Amazon S3 bucket gives an error that Anthropic Human Review must be off.

That label can appear when the organization's policy requires Anthropic Human Review. For customer-owned storage in Enterprise Frontier Safeguards (beta), the fix for a Human Review error follows the cause:

* **Policy requires Anthropic Human Review:** ask an admin to change the policy.
* **No Anthropic approval to turn it off:** an Organization Admin accepts the terms. If the terms aren't offered, ask your Anthropic account team.
* **Neither:** reload the page and save once more. If the error reappears, contact your Anthropic account team.

The same steps apply to the error saying that Anthropic doesn't offer Human Review of data in your own storage.